**`service.name` `claude-platform`**

`claude-platform` is the OpenTelemetry `service.name` on spans that the Claude API delivers to a Console telemetry destination, the backend endpoint registered to receive them. It identifies the API's span for a request, which has kind SERVER. The Claude SDK's span for that request has the same span name, such as `anthropic.messages.create`, but it has kind CLIENT and your own `service.name`. Either attribute separates the two, while the shared `anthropic.request.id` value pairs them. SDK and API spans are in beta, and API spans are available on the Claude API only.